Pendo, a product analytics company, collects billions of data points daily and trillions in total, and it has a very large tool set. It needed its agent to manage its own tool searching and routing across more than 150 tools without Pendo defining every decision path. Chief AI Officer Zain Lakhani said that with other providers Pendo had to build the routing logic itself. With Claude, used through Claude Managed Agents, he said Pendo supplied the tools, said what to call when, and Claude handled it.